**I assume installing Woodstitch just gives Claude some API calls and I have to design the listening test myself. Right?**

Not quite. The Woodstitch — Human TTS & Voice AI Evals plugin, listed in the Claude marketplace, adds two things. One is the set of Woodstitch MCP tools, which include `create_eval`, `start_eval`, `cancel_eval` and `delete_file`. The other is a skill that, in the listing's words, "knows when and how to run a listening test." So beyond the tools for creating, pricing, starting and stopping studies of text-to-speech audio, the plugin brings guidance on the timing and method of a listening test. The studies themselves are judged blind by paid human listeners.